Bedtime stories from a children's audio app are read aloud by a synthetic voice. When Claude's story gets cut short, the app currently tacks on a bracketed warning, which the voice then reads to a four-year-old.

A notice is only one way to handle an incomplete Claude Messages API response. When token limits or the context window cut the output off, an application can instead continue generating from where the response left off. The `stop_reason` field identifies these cases. In this Python example, `continue_story` is the app's own function:

```python
if response.stop_reason in ["max_tokens", "model_context_window_exceeded"]:
    story = continue_story(response)
```

For `max_tokens`, raising the limit is another option. Claude 4.5 and later models can return `model_context_window_exceeded`; earlier ones need the `model-context-window-exceeded-2025-08-26` beta header. If the request enables Resumable Messages (beta), `content` leaves out the incomplete block, so follow that feature's steps instead.